**Shrinking Surplus and the Case for Precision: Mid-Ohio Food Collective**

Food banks have long depended on surplus. For decades, food that grocers and manufacturers could not sell moved to regional food banks and then on to the pantries that serve families. Mid-Ohio Food Collective, a nonprofit and the largest food bank in Ohio, shows what happens when that flow contracts. It covers 20 counties in central and eastern Ohio through a network of more than 500 partner agencies and programs, and it is the subject of an Anthropic customer case study.

Nick Davis, its Chief Innovation Officer, traces the decline to better retail planning: "As grocers get better at supply chain management and demand forecasting, some of the supply that used to end up at food banks is captured before it reaches us." The drop in donated pounds arrived alongside changes to SNAP and disruptions to federal and state funding, while the number of people in the service area asking for help nearly doubled compared to before the pandemic.

Less food and more need forced greater precision about where each item goes. Davis's shorthand is "Right food, right time, right place, right service." A pantry visit usually signals another problem, such as a lost shift, a medical bill or a rent increase, so the Food Collective also connects households to housing, health and benefits support and tries to shorten how long they need charitable food assistance.

Its software reflects that aim. With Claude, the team rebuilt FreshTrak, once a pantry check-in system, into a platform used directly by the people it calls neighbors. The mobile app, described in the case study as launching "this fall," lets them find food, create a profile, reserve a visit at participating pantries, and get nutrition guidance, healthy recipes, health referrals and other assistance they qualify for.